A busy agent in the Claude Cookbook's async multi-agent orchestration recipe needs no special call to receive mail, since peer messages are attached automatically to the result of any tool it uses. An agent that has run out of work is in a different position, and it can block until another agent messages it. The tool for that case takes no inputs, so its Python definition has an empty schema:

```python
"input_schema": {"type": "object", "properties": {}},
```

This blocking tool, reserved for idle moments, is `wait_for_message`.